The Readwise plugin for Claude has six tools whose names start with `readwise_`:

- `readwise_search_highlights`
- `readwise_create_highlights`
- `readwise_list_highlights`
- `readwise_update_highlight`
- `readwise_delete_highlight`
- `readwise_get_daily_review`

Five of them act on Readwise highlights, covering search, creation, listing, updating and deletion. The sixth gets the daily review. The search, create and list names use the plural "highlights", whereas the update and delete names use the singular "highlight".